Anthropic's Building Effective AI Agents guide tells teams that they "are not bound by the simple architecture patterns," such as single agents, sequential workflows or parallel workflows. It says that combining patterns strategically can unlock capabilities that single approaches cannot achieve. The advice carries a condition: the guide recommends such combinations when business needs justify the added complexity.